SDK typing for `scope_id`, the `files.list` parameter that selects the files of one Claude Managed Agents (beta) session, starts at a specific release in each language. TypeScript needs `@anthropic-ai/sdk` >= 0.88.0, and Python needs `anthropic` >= 0.92.0. Earlier versions of either package do not type the parameter, so listing session outputs from `/mnt/session/outputs/` through the SDK requires one of these versions or a later one.